In a project that isn't a git repository, such as an SVN checkout, Claude Code subagents can still publish their changes with the version-control commands the project uses, and each one tells you what it published whenever opening a pull request isn't possible. That is how `/batch` behaves outside git. Two things enable it: Claude Code v2.1.281 or later, and a configured `WorktreeCreate` hook, which replaces the default git worktree creation.